Claude certification had reached more than 36,000 consultants at more than 1,300 organizations since its March launch, according to figures Anthropic published on July 23, 2026. In the same announcement, the company said that more than 400,000 people had completed Claude training that year through Anthropic Partner Academy, which is Anthropic's free training platform for partners.